Finding which address caused a URL validation failure takes only the first word of the error message in Claude Platform's Workload Identity Federation. A message reading `issuer_url: url must use https scheme` points at `issuer_url` and says its scheme is wrong. A failure on `jwks.discovery_base` or `jwks.url` is reported the same way, with that field's name leading the message. In each case the Claude API responds with HTTP status 400 and the error type `invalid_request_error`.